Team and Enterprise are the two Claude account types listed for the manufacturing plugin that drafts quotes, quality reports, and supplier requests. Anthropic's Claude changelog announced that organizations on either of those plans were able to install it. The plugin's name is Claude for Manufacturing, and it works from the systems a company already runs.